**I volunteered to be our team's Claude Code champion. Am I now in charge of the whole rollout?**

No. The Claude Code champion kit calls this part of the role "growing the circle", and it explicitly excludes building a program or owning a rollout. A champion is a team member who uses Claude Code well and helps colleagues pick it up. Your aim is to put a few lightweight habits in place so that adoption keeps moving once you stop actively pushing it. The test of success is easy to observe: when people other than you answer the questions posted in your team channel, the role has done what it was meant to do.